**Q: partial vs full vs new-policy in the gap tracker: what's the difference?**

These three `gap_type` values, defined by the gap-surfacer skill of the regulatory-legal plugin in Anthropic's claude-for-legal repository, describe how far a policy falls short of a new regulatory requirement and what work fixes it.

- `partial` means the policy addresses the topic but doesn't fully cover the new requirement, so it needs an amendment.
- `full` means the policy contradicts the requirement or silently omits it, so it needs a rewrite or a new section.
- `new-policy` means no existing policy covers the requirement, so one has to be drafted.

All three share the same typical reminder cadence, which is 30 days before the entry's `due` date.